**When to set `toolset_name` and when to leave it off**

`toolset_name` is a `tool_result` field reserved for answers to member calls, the calls Claude makes to individual tools inside a toolset. For the Claude API's browser use tool (`browser_toolset_20260801`), the value must be exactly `"browser"`. Dropping the field from a member result or sending another value causes `invalid_request_error`, and so does placing it on the result of a call that wasn't a member call.

```json
{
  "type": "tool_result",
  "tool_use_id": "toolu_01EgTXj1FjE2FCTt2zNFWLao",
  "toolset_name": "browser",
  "content": [{ "type": "text", "text": "Clicked element ref_5." }]
}
```